**Q: I'm adding my own mute buttons around an embedded Zoom meeting. One is for the person at the keyboard, and I'd also like a way to silence other people. Which calls do that?**

Zoom Meeting SDK Web Component View (`ZoomMtgEmbedded`) has three audio control methods. `client.mute()` acts on the current user: `true` mutes and `false` unmutes. `client.muteAudio()` targets a specific user by `userId`, and `client.muteAllAudio(true)` mutes everyone. The Component View skill in the partner-built Zoom plugin (anthropics/knowledge-work-plugins) marks those last two as host only.

```javascript
await client.mute(true);  // mute
await client.mute(false); // unmute

// host only
await client.muteAudio(userId, true);
await client.muteAllAudio(true);
```